The acceptance test for the Agent Battle bot server (anthropics/cwc-workshops) starts the Minecraft server and the bot, waits 30 seconds for world generation and bot spawn, and confirms an empty inventory. It then mines up to three oak logs and crafts planks, checking the inventory after each action.

```bash
./bot/server.sh &
node bot/bot.js &
sleep 30

curl -s :8088/state | jq .inventory   # → []
curl -s -XPOST :8088/action -H 'content-type: application/json' \
  -d '{"name":"mine_block","args":{"name":"oak_log","max":3}}'
curl -s :8088/state | jq .inventory   # → oak_log x3
curl -s -XPOST :8088/action -H 'content-type: application/json' \
  -d '{"name":"craft_item","args":{"name":"oak_planks"}}'
curl -s :8088/state | jq .inventory   # → oak_planks present
```